Months ago, someone on a veterinary-supply wholesaler's team switched on data sharing for one Claude model in a test project. Now a developer there wants encrypted copies of the ordering assistant's prompts and responses kept in the company's own Cloud Storage buckets, and she is looking for where to begin.

Enterprise Frontier Safeguards (EFS), in beta on Google Cloud's Agent Platform, provides that for the traffic it covers. Setup starts with a conversation: the company's Anthropic account team grants access and supplies the setup guide. A company without an account team contacts the Anthropic sales team at https://claude.com/contact-sales.

The old test setting has to come up first in that conversation. If data retention or data sharing is on for any Claude model in the company's projects, Anthropic must be told first. She reviews every project for both settings, including the test project, and opens her message with the results.